The `supplier-quote-request` skill in Claude for Manufacturing divides a sourcing event between Claude and the plant's buyer. Claude is told to draft, track, compute and recommend. The buyer sends every email and makes the decision. In its own words, the skill "never sends, never awards, and never closes on a quiet supplier," and it states that nothing goes to a supplier, and nothing is awarded or ordered, except by the buyer.